**Turning (728, 273) from Claude into a position on a 1920×1080 screen**

A standard-tier Claude model that receives a 1920×1080 screenshot locates elements in a 1456×819 version of it, so a returned point of (728, 273) corresponds to (960, 360) in the original. In Python:

```python
x_original = 728 * 1920 / 1456  # 960.0
y_original = 273 * 1080 / 819   # 360.0
```

This conversion is rescaling, the option for uploads that can't be changed. Had the application uploaded a 1456×819 copy, the point would apply to that copy without arithmetic. That alternative is called pre-resizing.